The ad-hoc `/download/attachments/...` URLs in Confluence are deprecated, so fetching a file's raw bytes calls for a different route. The confluence-api skill, part of Anthropic's claude-tag-plugins repository, points to a v1 endpoint for the job. Because the response is a 302 redirect, curl has to be given the `-L` flag to follow it and reach the file. The path takes the content ID and the attachment ID:

```
GET /rest/api/content/{id}/child/attachment/{attId}/download
```